Deciding when a Claude conversation is long enough to summarize takes a size estimate and a threshold. Set the threshold yourself, somewhere under the model's context window. For the estimate, either pass the messages to the token counting endpoint or sum the last response's `usage.input_tokens` and `usage.output_tokens`; output counts because the reply is sent in the next request, and prompt caching adds two cache fields to the sum. Once the estimate passes your threshold and a turn has completed, send an on-demand compaction request, which in Python means these arguments to `client.beta.messages.create`:

```python
betas=["compact-2026-09-04"],
compaction={"type": "summarize"},
```